**Case study: from scanned rainfall charts to a spreadsheet with Claude Opus 5**

A water utility holds years of scanned rainfall charts and reports. It already has a Claude Opus 4.8 pipeline that reads them, and it now wants Claude Opus 5 to produce a workbook and a short slide deck.

The existing prompt is the starting point, since Claude Opus 4.8 prompts perform well on Claude Opus 5 out of the box. Two inherited pieces get a second look. One is a paragraph of workarounds that was written to help the older model read chart images; it is re-validated because it might now be unnecessary. The other is the effort setting, which controls how much the model thinks. That value was carried over, so the team re-runs an effort sweep on its own evals.

For the scans themselves, the team supplies tools for cropping and inspecting images. Chart, document and diagram understanding is a strength of Claude Opus 5, and the model does best when it can analyze an image, crop it and visually check its work iteratively. Tool use also costs less for the benefit than thinking alone.

The material must fit within the 1M token context window, which on Claude Opus 5 is the default size and the upper limit alike. Reasoning, tool calling and instruction following stay consistent throughout that window.

For the deliverables, Claude Opus 5 can build a complex workbook with several sheets and non-trivial formulas, and it can produce a well-structured deck. The utility has a standard layout for both, so the prompt spells out those templates.